**Comparison: the two channel tags in the Zoom Team Chat API**

The Zoom plugin's Team Chat reference groups channel operations under two tags, Chat Channels and Chat Channels (Account-level). Several tasks appear under both with different paths and operation IDs. For a single channel, the first tag uses `/chat/channels/{channelId}` and the account-level tag uses `/chat/users/{userId}/channels/{channelId}`. Member operations append `/members` to either path.

| Task | Method and suffix | Chat Channels | Account-level |
|---|---|---|---|
| Get a channel | GET | `getUserLevelChannel` | `getChannel` |
| Update a channel | PATCH | `updateUserLevelChannel` | `updateChannel` |
| Delete a channel | DELETE | `deleteUserLevelChannel` | `deleteChannel` |
| List members | GET `/members` | `listUserLevelChannelMembers` | `listChannelMembers` |
| Invite members | POST `/members` | `InviteUserLevelChannelMembers` | `inviteChannelMembers` |
| Batch remove members | DELETE `/members` | `batchRemoveChannelMembers` | `batchRemoveUserChannelMembers` |
| Remove one member | DELETE `/members/{identifier}` | `removeAUserLevelChannelMember` | `removeAChannelMember` |

The Chat Channels tag also handles members that are groups. GET lists them and POST invites them on `/chat/channels/{channelId}/members/groups`, while DELETE on `/chat/channels/{channelId}/members/groups/{groupId}` removes one.

Activity logs do not follow the path pattern in the table. Both tags have an endpoint summarized as "List channel activity logs". Under Chat Channels it is `GET /chat/activities/channels` (`listAllChannelActivityLogs`). Under the account-level tag it is `GET /chat/channels/{channelId}/activities` (`listChannelActivityLogs`), a path with no `{userId}` in it. One further Chat Channels endpoint, `PATCH /chat/channels/events` (`PerformOperationsOnChannels`), performs operations on channels.